**Cutting down onboarding questions for a Team organization**

Priya is an Owner of a 40-person agency on a Claude Team plan. Each new developer who tries to run Claude Code in the cloud messages her about the same GitHub and environment steps, and she has started keeping a screenshot guide to paste into chat.

The setting she needs is Quick setup, an organization setting that removes steps from members' GitHub setup and cloud environment setup. A cloud environment is the saved configuration that controls a session's network access, environment variables, and setup scripts. Quick setup is off by default on Team and Enterprise plans, so her developers have been getting the longer path.

An Owner turns it on. Priya opens **Organization settings > Claude Code** at claude.ai/admin-settings/claude-code and switches on the **Quick setup** toggle.